**Q: My job only reads Claude's Slack settings for a weekly report. Which key and permissions should I request, and from whom?**

Go to your organization's primary owner and ask for an Enterprise Admin API key with the `read:claude_tag` scope. Add `write:claude_tag` only if the job will make changes; a report that just reads doesn't need it. The key alone isn't enough, though. Claude Tag (Claude answering mentions in Slack) must already be set up with at least one Slack workspace or Enterprise Grid. The key belongs to the organization and continues to work after its creator leaves, so keep it private and out of source control. The Claude Tag API is a beta for Claude Enterprise organizations only.